Plans changed twice in one week on Marta's customer support team. One agent needs a few days away for a family wedding, and another had booked leave for a trip that has now been called off. Marta would like to sort out both without leaving her conversation with Claude.

Handling time-off is one of the jobs that Deel's listing in the Claude marketplace names for the Deel plugin, which connects Claude to a user's Deel account. The plugin includes a tool for each direction:

```
create_time_off_request
cancel_time_off_request
```

The wedding calls for `create_time_off_request`, and the abandoned trip calls for `cancel_time_off_request`. Marta selects "Add to Claude" on the Deel listing to connect her company's account. According to the listing, time-off is handled in natural language, so she writes what she wants in plain words.